# Questions and answers: memory stores and environments in `ant apply`

`ant apply` is the `ant` CLI command, available in version 1.30.0 or later, that creates and updates Claude API resources from files.

**What do I put in an environment or memory store file?**
Write the request body that you would send to that kind's create endpoint. Environments are YAML files in `environments/`, and memory stores are YAML files in `memory_stores/`. Here is `memory_stores/review-notes.yaml`:

```yaml
# yaml-language-server: $schema=https://platform.claude.com/schemas/ant/beta/memory_store.json
name: Review notes
description: Recurring issues and house-style decisions the reviewer has recorded between runs.
```

**What does the first line do?**
It is a comment that tells the YAML language server which schema describes the file. For an environment, the URL is `https://platform.claude.com/schemas/ant/beta/environment.json`.

**Must these files be YAML?**
No. JSON and Markdown also work, as they do for any resource other than a skill. In Markdown, the frontmatter becomes the request body. The prose fills `description` for an environment or memory store, `system` for an agent, and the first message for a deployment.

**How does a deployment use them?**
It names them by relative path in its frontmatter:

```yaml
agent: ../agents/reviewer.md
environment_id: ../environments/cloud.yaml
resources:
  - path: ../memory_stores/review-notes.yaml
    access: read_write
```

The environment path is sent as that environment's ID, and the agent path is sent as `{type: agent, id, version}`. The memory store goes under `resources`, where `path` identifies its file and `access: read_write` sets the access level.

**Can I see the result before anything is created?**
Yes. `ant apply --dry-run` prints the detailed plan, which shows the fields of each new resource or a diff of each update, and exits without making changes.